**`/teams/{id}/users/{uid}` and related PagerDuty team endpoints**

`PUT/DELETE /teams/{id}/users/{uid}` adds a user to a PagerDuty team or removes one. The PUT body sets the member's role to one of three values:

```
{"role":"manager"|"responder"|"observer"}
```

`GET /teams/{id}/members` lists a team's members with their role. `PUT/DELETE /teams/{id}/escalation_policies/{eid}` associates an escalation policy with the team or dissociates it. These endpoints appear in the PagerDuty API reference of the pagerduty-api skill in Anthropic's claude-tag-plugins repository.